**My Claude deployment shows a budget amount of "2500" USD. Did I really set a $2,500 limit?**

No, that budget is $25. In the Claude Managed Agents beta, the `amount` in a deployment's budget is expressed in cents, so "2500" means $25 and "500" means $5. The `budget` object has `type` set to `"limit"` and a `max_list_cost` object holding the amount and currency:

```json
"budget": {
  "type": "limit",
  "max_list_cost": {
    "amount": "2500",
    "currency": "USD"
  }
}
```

Note that `amount` is a string, written in quotes. Code that displays the budget in dollars should parse the string as a number and divide by 100.